**How did Wondr Health keep the discovery phase short when building its AI coach?**

Wondr Health came to the engagement with its materials already written. When the digital health company began working with the engineering firm Blank Metal on Wonda, its AI coach powered by Claude through Amazon Bedrock, it brought four things: user personas, program content, escalation guidelines, and a personality document. Anthropic's customer story on Wondr Health says this preparation compressed weeks of discovery into days and accelerated the build. The same preparation carried into evaluation, where Wondr employees adopted personas to test the coach.